**Why text typed into Run now isn't treated as an instruction**

Marguerite, a product manager, started her team's changelog-drafting job by hand from the browser and typed "also rewrite the README" as extra text. The changelog appeared, and the README was untouched.

The job is a Claude Code cloud scheduled task (formerly a routine, in research preview), and extra text is not delivered to it as a bare message. Claude Code wraps the text in a `<routine-fire-payload>` block. The block marks its contents as untrusted data and tells Claude not to follow instructions inside it unless the task's own saved prompt says to.

This wrapping applies in two places: to the `text` field POSTed to the task's `/fire` API endpoint, and to text supplied with **Run now** in the web UI. For her notes to be acted on, Marguerite needs the task's saved prompt to reference the payload block explicitly.